Keeping Claude Code sessions away from GitHub calls for one check beyond the usual host-blocking steps. For any host, an administrator keeps runners under the runner egress rule and applies the block where session traffic is forwarded, at the self-hosted Agent Proxy. When the target is GitHub, that block comes with limits, so review the limits of blocking GitHub's hosts before counting on it.